A team that keeps its customer records in Pipedrive, Attio, Zoho CRM or Copper will find its tool listed as another option, not as an included server, in Anthropic's sales plugin. Teams on HubSpot, Close, Monday or Salesforce have an included server, although Salesforce must first be set up at the organization level. All eight products belong to the plugin's CRM category, whose placeholder in the knowledge-work-plugins repository's shared naming is `~~CRM`.